A platform engineer at a logistics company has a list of accounts pulled from Anthropic's admin APIs, and he has been matching it to Cowork activity logs by hand in a spreadsheet. He wants one field to join on.

Cowork's OpenTelemetry monitoring, offered on Team and Enterprise plans, sends that field with its events. The standard attribute `user.account_id` holds the account ID in the tagged format that Anthropic admin APIs use, for example `user_01BWBeN28...`. It is separate from `user.account_uuid`, which holds the user's account UUID, so he joins his admin API list on `user.account_id`.

The attribute appears on first-party deployments only, and a third-party deployment doesn't export it. For sessions that run on a user's computer, monitoring requires Claude desktop app version 1.1.4173 or later.